"Another meeting running" (Error 3005) blocks a user from joining a new meeting through the Zoom Meeting SDK for Web. According to the troubleshooting guide in the Zoom plugin from Anthropic's knowledge-work-plugins repository, the cause is that the user is already in another SDK meeting instance. The fix is to leave the current meeting and only then join the new one:

```javascript
// Leave current meeting first
ZoomMtg.leaveMeeting({});
// Then join new meeting
```